Every month, the operations lead at a freight insurer's claims desk asks why adjusters can't reach the claims-triage agent with their ordinary company login. The agent runs on a self-hosted Claude Managed Agents server, and its developer has been hunting for an environment variable that switches the login on.

No such variable exists. Single sign-on is configured with `auth.issuers`, the list of OpenID Connect issuers whose tokens the server accepts. The setting has no default and can be set only in the server's YAML settings file: `compose.config.yaml` on Docker Compose, or the `server.config` value of the server Helm chart on Kubernetes.

```yaml
auth:
  issuers:
    - name: company-login
      issuer_url: https://login.example.com
      audiences: [claims-agents]
      roles:
        - group: adjusters
          role: user
```

On Docker Compose, apply the edit with `docker compose restart cma-server`. Then confirm that `docker compose ps cma-server` shows `healthy`, because the restart succeeds even when the server can't start.